A consultant preparing for a first call wants to know more than a contact's phone number. He also wants a sense of the business the person works for. The Apollo plugin's enrich-lead skill covers this in its third step, which comes after Claude has enriched the person.

Claude calls `mcp__claude_ai_Apollo_MCP__apollo_organizations_enrich` with the person's company domain. The purpose is to pull firmographic context, that is, descriptive facts about the company as an organization. The contact card that the skill presents next has places for company details such as industry, employee count, revenue range, total funding raised and headquarters location.

The consultant makes no separate request for this. Running `/apollo:enrich-lead` on the contact includes the company lookup as one of its steps.